**My `EnvironmentWorker` refuses work items, but only for sessions that have a memory store attached. What should I look at?**

Look inside `/mnt/memory/`. In a self-hosted Claude Managed Agents environment, the SDK worker (Python, TypeScript or Go) owns the lifecycle of each per-store directory: it creates the directory when the session starts and removes it when the session ends. If anything already exists at that path, it refuses the work item.

So a directory such as `/mnt/memory/user-preferences/` that you created by hand will block a session that attaches the "User Preferences" store. Your job is to provide only the writable parent, `/mnt/memory`. A directory left by a killed worker, or one in use by another session on the same host, occupies the path too.